**Giving a cloud session a skill without using your claude.ai account**

You may want a Claude Code cloud session to have a skill without enabling it on your claude.ai account. The personal folder `~/.claude/skills/` won't work, because cloud sessions don't read it. A plugin enabled only in your user settings won't work either, since cloud sessions don't load those plugins. What does work is putting the skill folder in the repository and committing it under `.claude/skills/`. If the work happens in a project's cloud threads, verify which of those threads load the committed skill.